Curious whether a tighter output limit would shorten the wait in his workout-planner app, a developer habitually types trial values straight into the main configuration and tries to remember to undo them.

Claude API latency work done through `/claude-api latency-optimize` handles trial values differently. A setting that is only being measured is kept in a test runner or behind a flag, a switch that turns the trial value on.

For the workout planner, the tighter limit lives in the timing harness or behind such a flag. The current setup and the trial can then be timed in one run, on the same tasks and from the same client. The limit is called a win only when the project's eval, its quality test, shows that plans stayed good and the measurement shows a shorter wait.